**Handoff memo: calling the Rate Limits API from our other services**

To the teams that own non-Python services:

Our Python tooling already reads Claude API rate limits through the Rate Limits API, which belongs to the Admin API. Here is what you need to do the same in your language.

**Two accessors per SDK.** One reaches the organization's limits, and the other reaches a workspace's limits.

| Language | Organization | Workspace |
|---|---|---|
| Rust | `client.organization().rate_limits()` | `client.organization().workspaces().rate_limits()` |
| PHP | `$client->organization->rateLimits` | `$client->organization->workspaces->rateLimits` |
| Java | `client.organization().rateLimits()` | `client.organization().workspaces().rateLimits()` |
| C#, Go | `client.Organization.RateLimits` | `client.Organization.Workspaces.RateLimits` |
| TypeScript | `client.organization.rateLimits` | `client.organization.workspaces.rateLimits` |
| Python | `client.organization.rate_limits` | `client.organization.workspaces.rate_limits` |

Notice the spelling. Python and Rust use `rate_limits`, TypeScript, Java and PHP use `rateLimits`, and C# and Go capitalize each segment. Java and Rust reach the resources through method calls.

**The environment variable.** The Anthropic SDK's default client takes the Admin API key from `ANTHROPIC_API_KEY`, and the CLI does the same. Check what your service currently stores there before you make the first call.

**The credential.** If that variable holds a workspace key, or any other key scoped to one workspace, these endpoints won't work with it. That applies to the workspace column of the table as much as to the organization column. You need Admin API credentials, which means a Console Admin API key, an access token carrying the `org:admin` scope, or a personal or service account key scoped to the whole organization. A personal or service account key has only the permissions of the user or service account it belongs to.